A reader opening one of these HR reports finds 2-3 key takeaways under Executive Summary, then a Key Metrics table giving each metric's value and its trend as up, down or flat. Detailed Analysis follows with charts, tables and narrative, then Recommendations, and finally Methodology, which explains how the numbers were calculated and any caveats. Above all five sits the heading `## People Report: [Type] — [Date]`. This Markdown layout is the output template of people-report, a skill in the human-resources plugin of Anthropic's knowledge-work-plugins repository.